**Is there a separate prompting discipline for Chinese?**

*Beginner question, sorry. My app will have Claude write product blurbs in Simplified Chinese. Must I learn special multilingual prompting, or is ordinary prompt engineering advice still useful?*

Ordinary advice is useful. General techniques from prompt engineering, the practice of writing better instructions for the model, carry over to multilingual work with Claude and improve the quality of its output in other languages.

Add three language-specific practices on top, whichever Claude model you use:

- State the input and output languages explicitly. For more fluency, ask for "idiomatic speech as if it were a native speaker."
- Submit Chinese text in its native script, not in transliteration.
- Consider cultural and regional context, since effective communication often takes more than pure translation.